**Blocking or allowing a host in a Claude Tag Bundle**

Stopping requests to a host, or letting them through, means stating two things: which requests are affected and what happens to them. In the beta Claude Tag API for Claude Enterprise organizations, the first goes in the `match` object and the second in the `action` object, and neither may be omitted when adding an entry. This body for `POST /domains` blocks a host; `{"type": "allow"}` would permit it instead.

```json
{
  "match": {"hosts": ["example.com"]},
  "action": {"type": "block"}
}
```

The result is a domain entry, which appears in error messages under the name Bundle Domain.